A botched database migration at a pet-sitting marketplace wiped the column holding one agency's Claude tokens. The agency now wants its link ended, and the developer has no token to hand over.

The Claude Platform OAuth revocation endpoint doesn't depend on having one. It applies token revocation (RFC 7009) and also takes connection IDs and user profile IDs. Send a `POST` to `https://auth.claude.com/v1/oauth/revoke` with client authentication and exactly one of `token`, `connection_id`, or `user_profile_id`:

```json
{
  "client_id": "<client ID>",
  "client_assertion_type": "urn:ietf:params:oauth:client-assertion-type:jwt-bearer",
  "client_assertion": "<JWT>",
  "user_profile_id": "<the agency's user profile ID>"
}
```

Sending none or more than one of the three returns `invalid_request`. The same error appears when the user profile has too many connections for one request; some may have ended, and the rest are ended with each `connection_id`. Claude Platform OAuth is in beta, so this can change.